**`project_search` in the `Projects` tool (TypeScript Agent SDK)**

`project_search` is one of the `method` values of the `Projects` tool, which works on the claude.ai Project attached to the session. It queries the project's knowledge base using the text in `query`. The optional number `n` caps how many hits come back and defaults to `5`. This input asks for at most three hits:

```json
{ "method": "project_search", "query": "launch checklist", "n": 3 }
```